**I'm drawing an architecture diagram for Claude Models on Google Cloud (Anthropic managed) and put one big Google Cloud box around everything. Accurate?**

Not quite, and two details should change. First, label Anthropic as the data processor. Google Cloud handles access and billing for Claude Models on Google Cloud (Anthropic managed), but the offering is the Claude API run by Anthropic, and Anthropic is the party that processes the data.

Second, let part of the picture extend past the Google Cloud box. Some supporting services process data outside Google Cloud, and Anthropic's trust and safety systems are one example. A single boundary around every component would suggest that all processing happens within Google Cloud, which isn't the case.